**Manual and automatic controls**

A manual control, in the security posture response of Claude's Compliance API (`GET /v1/compliance/organizations/{organization_id}/security_posture`), is one that only a person can check. An automatic control instead reads a value from the organization, and that value is usually one of the organization's settings. Reading a value does not always involve a comparison: only some automatic controls are checked against a recommended value. On a manual control, the `current_value` field is null.